On a rented Linux server with Docker Compose, a moving company's developer is provisioning a tunnel for a quote-estimating assistant. He wants the certificates and token in a folder and has typed a bare folder name as the destination.

The destination needs a prefix. In MCP tunnels on Claude Platform (research preview), `setup init` and `setup renew-cert` share an `--output` flag with two accepted forms:

| Form | Destination |
| --- | --- |
| `dir:/path` | A directory |
| `k8s-secret:NAME` | A Kubernetes secret |

For his server, the directory form applies:

```bash
docker compose run --rm setup init --api-url "$API_URL" --output dir:/path
docker compose run --rm setup renew-cert --output dir:/path
```

Leaving the flag out is not an option here. A default, `k8s-secret:mcp-tunnel`, is auto-detected only when the command runs in a Kubernetes pod, and `--output` is required everywhere else.